**Q: Why won't clinical-note-extract workers output SNOMED or ICD codes?**

Rule 4 of the skill is "never emit a code", and it answers failure mode 3 in the skill's `failure-modes.md` catalog: fabricated terminology codes. The catalog, in Anthropic's anthropics/healthcare repository, describes a model emitting SNOMED, CUI, MeSH, MedDRA or ICD identifiers that are syntactically well-formed but wrong in one of two ways. Either the identifier does not exist, or it exists and maps to the wrong concept. The clinical-note-extract skill uses two guards together: Rule 4 for the workers, the subagents that each read one note, and the orchestrator's validation pass, which runs afterward and includes a per-system code lookup.